**I assume Oracle's AIDP plugin for Claude Code goes through Oracle's own command-line tool. Right?**

That is correct. The Oracle AI Data Platform Workbench Engineer Agent, the Claude Code plugin made by Oracle, runs via the official Oracle `aidp` CLI (command-line interface). The tool's name matches AIDP, the abbreviation for Oracle AI Data Platform. The plugin is a 37-skill agent that operates the Spark/Delta lakehouse in natural language, and its listing in the Claude plugin marketplace closes with the sentence "Runs via the official Oracle aidp CLI."